**Sonnet 5 as the classifier default for external Claude Code sessions**

Sonnet 5 became a default inside Claude Code on July 14, 2026, under one condition: the session had to be an external one. Validation happened when the session made its first request, and the model then remained pinned until the session ended. The component that took on this default, in release 2.1.210, was the permission classifier of auto mode.